The Claude Tag model list is the set of Claude models that people can pick when they work with Claude in Slack. Anthropic manages which models are on offer, and each organization's settings then narrow that catalog down to what its members may use. Two companies can therefore see different choices even though both draw on the same Anthropic-managed offering. Model choice in Claude Tag comes with Team and Enterprise plans; it isn't available on the Free, Pro, Max, or Ultra individual plans or for third-party deployments.